Podcast producers use an outlining tool that has Claude arrange interview clips into an episode. Its developer wants a side panel where Claude's reasoning scrolls by in real time. He has spent an afternoon changing request options on Claude Opus 5.6, and the panel still fills only late.

No option will change that. With `display` set to `"summarized"`, the `thinking` field of a `thinking` block holds a summary of Claude's reasoning in place of the raw text. On Claude Opus 5.6 and Claude Sonnet 5.6, that summary is delivered per block, and only once the reasoning in the block is finished. The Claude API has no request setting that streams it during the thinking on these two models.

For a panel that moves while Claude works, he can request thinking titles with `display: "titles"` or stream the estimated token count, which is in beta.